**Bedrock user here, on bedrock-runtime. Is Claude structured outputs still a beta thing for us, or stable?**

It's stable. Structured outputs, the feature in which Claude's response is JSON shaped by your schema, has stable status on both Amazon Bedrock and Amazon Bedrock (bedrock-runtime). On the AWS side, Claude Platform on AWS has it as stable too.

The same status holds on the other supported platforms: the Claude API itself, Microsoft Foundry, and Claude Models on Google Cloud in both forms, Anthropic managed and Google managed. That makes seven platform options in total, and none of them lists structured outputs as beta.